**Finding selectors for a static page**

Selectors for a static HTML page can be found by opening the HTML file and reading it, after which a Playwright script is written around them. That approach has a fallback: should the reading fail or prove incomplete, the page gets the treatment meant for dynamic web apps. These instructions to Claude form the static HTML branch of the decision tree in the webapp-testing skill, part of Anthropic's anthropics/skills repository on GitHub.